The `advisor` member of a `multiagent_20261001` block is where Claude Managed Agents (beta) configures an advisor, which the agent consults mid-turn. It sits beside `subagents` and `workflows`, in the form `advisor: {"type": "enabled", "model": ...}`. An advisor does not belong in `subagents.predefined_agents`; that roster takes string IDs, agent references and `{type: "self"}`. Advisor models are not available on Amazon Bedrock, where `multiagent` takes only the older `coordinator` type.